A jeweller's laser engraved a name on a ring for an order that the agent had already abandoned. An engraving can't be polished away, so the developer needs a safeguard.

The workshop uses Claude Managed Agents with async tools, where the server can close a call before the client answers. It writes an error result, but your code keeps running. Two checks help. Don't start a call that already has a result or whose thread has terminated (track `session.thread_status_terminated`). Then look again before each step that can't be undone. In Python, with `call` as the `agent.custom_tool_use` event:

```python
closed: set[str] = set()

def note_result(event) -> None:
    if event.type == "user.custom_tool_result":
        closed.add(event.custom_tool_use_id)

if call.id not in closed:
    fire_laser(call)  # your own code
```

For a subagent's call, a copy of the error result usually reaches the primary thread's stream, sometimes ahead of the call's own event, so note results even for IDs you haven't seen yet.